**How can I tell if my organization has the side panel for MCP Apps in Claude?**

The side panel isn't available in every organization or conversation, so test with a view (a rendered instance of your app's UI) that supports the `fullscreen` display mode:

1. Reload Claude on the web, or reload the main Claude Desktop window.
2. Open your app in a conversation that has the unified Claude experience, which combines chat and Cowork.
3. Look above the inline view for the expand button, an icon that Claude shows there.

When no expand button appears, your organization may not have access. Keep your MCP App working without the side panel.